**One comment, two things start**

Someone posts `@claude review` on a GitHub pull request to get a review from Claude Code Review, and a second Claude process starts too. This happens when the repository also runs the Claude Code GitHub Action in interactive mode and has left its trigger phrase at the default, `@claude`. Giving the Action a different trigger phrase keeps the two apart.